**Isolating the desktop for an SDK computer toolset driver**

A computer toolset driver is the code that carries out Claude's mouse, keyboard and screenshot calls under the beta Python or TypeScript SDK toolset. Before pointing it at anything beyond a throwaway machine, isolate the desktop. Give each session a dedicated container or VM with minimal privileges. It should hold no credentials, have no host mounts, and contain only the applications that the task needs. The program that calls the Claude API runs outside that container or VM.